Six skills, named in one Claude marketplace listing, cover the following jobs: charting business figures (chart-from-data), resolving and remembering a dataset (data-source), telling a story from data (data-story), visualizing an Excel selection (excel-visual), producing a shareable page (story-artifact) and setting a brand (story-brand). The listing that names all six belongs to the Zebra BI plugin.